**Avoiding disclosure of a live vulnerability when scanning with Claude Security**

A live vulnerability can become exposed through the scan results themselves when the repository is public, because a review on a pull request or a job summary can reveal it. Where that possibility matters, the advised route is a local scan, with CI left out. This warning comes from the CI documentation of the Claude Security plugin for Claude Code and applies to its GitHub Action.